"Interleaved thinking" is the Claude Platform name for reasoning placed between tool calls. Once a tool has returned, a supported model such as Claude Opus 5.6 can consider the result before it issues another call or writes its answer. An agent that works this way can revise its plan to match what its tools report, instead of carrying out the plan it formed at the beginning.